**Q: Folder layout checks out, yet zero repo skills load. What prerequisites could I be missing?**

Check two things. The first is the sandbox type. Claude Managed Agents (beta) discovers repository skills in cloud sandboxes only. Self-hosted sandboxes don't support GitHub repository resources, so the `.claude/skills` scan doesn't run in them.

The second is the agent's tools. Discovery depends on the `read` tool, which is part of the agent toolset. It's enabled by default, so an untouched configuration is fine, but an agent that has `read` disabled won't load repository skills. If someone turned it off while tightening the agent's configuration, switch it back on. The scan runs once at session start, so test either fix with a new session.